Tsukumo Labs Inc. turns opt-in desktop traces into reviewed specs that run as Claude-powered agents. A desktop trace is a record of activity on a computer desktop, and "opt-in" means that it is collected with agreement rather than by default. The company turns those traces into a spec, a written specification of the work, which is reviewed and then runs as an agent built on Claude. This account of the company's work comes from the description of its session at Code with Claude.